**Must an existing key ring be in a particular region for Claude?**

A team that already has a key ring may wonder whether its region rules it out for customer-managed encryption keys (CMEK) in Claude. It does not, because a key in any Google Cloud KMS location can be used. If the team wants the lowest latency, though, the locations to pick are `us-central1` or `us-east5`.